# MCP connector or user-defined tool: comparing the controls in the Claude API

A capability can reach Claude through an `mcp_toolset` entry, which belongs to the MCP connector, or through a tool that the developer defines. The MCP connector is a server tool and requires a beta header that your platform accepts (`mcp-client-2026-11-21`, `mcp-client-2026-09-15` or `mcp-client-2025-11-20`). The two routes differ in which optional properties they allow.

| Property | `mcp_toolset` | User-defined tool |
| --- | --- | --- |
| `cache_control` | Yes | Yes |
| `defer_loading` | Through the MCP toolset configuration | Yes |
| `strict` | No | Yes |
| `allowed_callers` | No | Yes |
| `input_examples` | No | Yes |
| `eager_input_streaming` | No | Yes |

If the requirement is that tool names and inputs follow your definitions, the property is `strict`, and the MCP entry lacks it. The wait tool, `computer_toolset_20260801` and `browser_toolset_20260801` lack it as well. On a user-defined tool it comes with one condition: `strict: true` rules out a code execution caller in `allowed_callers`.

If Claude should see sample input objects, `input_examples` is the property, and server tools such as the MCP connector don't offer it.

If a tool's input should stream in fine-grained form, only a user-defined tool qualifies. There `eager_input_streaming: true` switches it on, while `false` keeps the standard buffered behavior.

Caching doesn't separate the two routes. Either kind of entry can hold `cache_control` to mark a prompt-cache breakpoint at its definition, subject to the general rule that a tool with `defer_loading: true` can't also carry one.